"Do I have to generate a developer key and pay before I can even try this?" asks Priya, who volunteers as social-media lead for an animal shelter and has no technical background. For Antwork, the social-media plugin in the Claude marketplace, the listing says no on both counts. Antwork has a free plan, it uses OAuth sign-in, and it needs no API key. Priya therefore authorizes access by signing in and has no key to create or paste. The plugin includes a connector named Antwork, described as its MCP connector, which connects to api.antwork.io. The multi-step workflows in the Antwork toolkit run through that connector.